Sending a pause with `x-api-key` has a consequence for whoever wants to resume the agent later. On a self-hosted Claude Managed Agents server, the server API key is treated as an administrator, and under the built-in roles a non-administrator cannot undo a pause set at that level. The same lock applies after an administrator pauses on top of a non-administrator's existing pause. In either case the result is an administrator's pause, and unpausing takes an administrator.